**Q: My company uses Glean and I spotted a Glean plugin for Claude. What would I actually use it for?**

The Glean plugin is listed in the Claude plugin marketplace on claude.com, and it has three stated uses. You can search your company's knowledge with it, you can chat with Glean Assistant, and you can discover and use the skills and connected tools that are available to your organization. That third use is tied to your own organization, since it covers the skills and tools your organization has available. The marketplace listing has an "Add to Claude" button, and the plugin runs on your computer.